Four developers at a small fintech startup each work differently. One lives in the terminal, one uses VS Code, one has moved to Cursor, and one won't leave a JetBrains editor. Their CTO wants a single coding assistant that doesn't force anyone to change editors.

Claude Code, Anthropic's coding product, has an entry point for each of them. In the terminal, it works with the user's CLI (command line interface) tools alongside popular IDEs, the editor environments where developers write code. For editors, the form of integration differs by product:

- VS Code, plus Cursor and Devin Desktop: a native extension
- JetBrains IDEs: a terminal plugin

The VS Code and Cursor users take the native extension, the JetBrains user takes the terminal plugin, and the fourth developer starts Claude Code in the terminal.